# Scoping a Claude Enterprise MCP tunnel project: four things to inventory

Before estimating a Docker Compose rollout of an MCP tunnel, take stock of four areas. Each belongs to a different person, so the questions can go out in parallel.

**The organization.** Ask an Owner (Owner or Primary Owner in claude.ai) about plan and settings. The organization has to be on the Enterprise plan and located in a supported region. Access to MCP tunnels comes by request to the Anthropic account team, and the Owner creates the tunnel only after it is granted. API key creation must be turned on as well, since the tunnel's tokens can't be created without it.

**The history.** Find out whether a tunnel already exists in claude.ai. A tunnel from the research preview shows a **Beta** badge or **Beta token** on its page, or lacks a **Connect tokens** section. Any one of these signs means that the "Upgrading from research preview" guidance comes before the Docker Compose setup.

**The servers.** List each MCP server that will be added as a connector, and ask its maintainer three things: whether it uses the Streamable HTTP transport, whether it requires OAuth, and whether it fits the limits for MCP servers. All three answers must be yes.

**The machine.** Confirm the platform first, because a Kubernetes target is set up with Helm instead of Compose. For Compose, the target is a Linux host or VM that has:

- Docker Compose 2.24 or later
- cosign 3 or later
- OpenSSL 3
- a user with access to Docker and `sudo`

The engineer runs the setup commands in bash or zsh. The firewall must permit DNS, plus outbound connections on TCP 443 to the required hostnames.